**Renewing a certificate whose signing key is gone**

Hassan gets a reminder that the TLS certificate on his team's Claude Code proxy needs renewal. He looks for the signing key to issue a new one from the same certificate authority (CA) and finds that it no longer exists.

This is expected with Claude Code's self-hosted Agent Proxy. The CA script used for the proxy deletes the serving CA's key, so renewing the listener certificate means replacing the serving CA too.

Hassan runs the CA script with `DEST` set to a new folder. From it he uses only the new `serving-ca.crt`, `tls.crt`, and `tls.key`. Every runner must trust the new CA beside the old one before the proxy restarts with those files. When he finishes, he deletes the new folder, because it still contains private keys.